A shift supervisor once got a message from a tool saying only that a file had been saved, and nobody ever opened it. The `data-consolidate` skill in Claude for Manufacturing tells Claude to print every document it produces in the reply, in full. The person reads the reply, and the skill holds that a document only on disk has been neither seen nor checked. Saving a copy as well is fine, as Word or Excel, but never as `.txt` and never instead of the reply.

Related rules come from `../../shared/replies.md`. A record handed to another skill is saved and summarised, never pasted as raw YAML. The name on an approval is asked for, never taken from the account.